All client data at a fleet maintenance software company lives in a SQL warehouse, and the data engineer would rather write a query than deploy someone else's script. He also wonders whether he must upload client names to learn which ones qualify for Anthropic's safeguards.

No upload is involved. The eligibility check for Enterprise Frontier Safeguards (EFS) on Claude Platform happens on the platform's own systems, where each customer is matched against Anthropic's eligibility list. Anthropic receives neither the company's customer list nor any customer's name from this check.

He has two ways to run the match. One is the matching script that the Anthropic account team provides. The other is to take the rules from the script's instructions and apply them with his own tools, which allows the warehouse query as long as it follows those rules.